A QA engineer set up an automatic checker in Claude Code that is supposed to run the test suite before Claude finishes. The checker reads files without trouble, but the test command never runs, and no approval prompt appears for him to accept.

The cause is how Claude Code runs agent hooks, the experimental hooks with `type: "agent"` that spawn a subagent to verify a condition. Agent hooks run in `dontAsk` mode, so Claude Code denies any command that needs approval instead of asking about it.

The fix is to approve the command ahead of time with an allow rule. For a project whose tests run with `npm test`, a rule such as this one lets the hook's subagent run the suite:

```
Bash(npm test *)
```

Other commands that need approval remain denied inside the agent hook.